Human review is required for any line extracted from a request for quotation that shows up as a phone photo of a print with markings on it. Claude is told to take only what can be seen in the image and then flag that line so a person checks it. The rule appears in the customer-inquiry-intake skill, which ships in Anthropic's Claude for Manufacturing plugin.